A container's ID, once a Claude Messages API response includes a container, belongs on every request that follows in a manual tool-use loop. The rule covers ordinary follow-up requests that return tool results. It equally covers requests that resume a `pause_turn`, the stop reason that appears when a server-side tool hits its iteration limit and that the Claude Go SDK names `anthropic.StopReasonPauseTurn`.